A genealogy app feeds Claude typed family letters, PDF parish histories and hits from its own archive index. Each reference under an answer needs a different label, and the developer cannot find one shared position field to print.

In the Claude API C# SDK, every entry in `TextBlock.Citations` is a `TextCitation` union, a wrapper holding one of several location types. One approach switches on `.Value`, where `text` is a `TextBlock`:

```csharp
foreach (var citation in text.Citations ?? [])
{
    switch (citation.Value)
    {
        case CitationCharLocation c:
            Console.WriteLine($"chars {c.StartCharIndex}-{c.EndCharIndex}");
            break;
        case CitationPageLocation p:
            Console.WriteLine($"pages {p.StartPageNumber}-{p.EndPageNumber}");
            break;
        case CitationsSearchResultLocation s:
            Console.WriteLine(s.Source);
            break;
    }
}
```

The other approach calls `TryPickCitationCharLocation`, `TryPickCitationPageLocation`, `TryPickCitationContentBlockLocation`, `TryPickCitationsSearchResultLocation` or `TryPickCitationsWebSearchResultLocation`. Spelling matters: the last two, for search results and web search results, have `Citations` in the plural. The `?? []` guard covers blocks whose `Citations` is null.